Before changing a piece of code, a developer may need to know where a symbol is defined, what calls it, what it calls in turn, which paths connect it to other code, and which files and tests are related. Claude can look into these questions, and into the likely impact of the change, by drawing on source locations and graph evidence from indexed repositories. That access comes from the Graphify plugin in the Claude Marketplace.